What role does a single sign-on caller get on a self-hosted Claude Managed Agents server when none of their groups match an item in the issuer's `roles` list of group and role pairs? The answer is the value of `default_role`, provided that the `auth.issuers` entry sets it. Leave that field out unless all people who can obtain a token for this audience should be let in. An entry may carry `roles` alone, `default_role` alone, or both, but it needs one of them.